**Decision guide: which target to remove from a Plugin's installation settings**

Administrators of a Claude Enterprise organization can use the Remove Plugin Installation Setting endpoint of the Claude Plugins API to delete one setting at a time from an organization-owned Plugin. The Plugins API does not serve Claude Platform (Claude Console) organizations or organizations with HIPAA readiness enabled. The choice to make is the target, meaning whose setting is deleted.

**The Plugin should follow its marketplace's default again.** Remove the `organization` target. The Plugin goes back to the default installation setting of its marketplace. This call does not clear what individual RBAC Groups (groups of members) have set for the Plugin, so those settings remain in place afterward.

**One group should stop having its own setting.** Remove that group's target by passing the group's ID. Its members then fall back to the organization-wide setting or to the settings held by their other groups.

**Both levels should be cleared.** Each request removes a single target, so the `organization` setting and every group's setting need separate removals, sent one at a time.

**The target has no setting of its own.** There is nothing to remove, and the endpoint answers 404. A Plugin that already inherits its marketplace's default is in this position for the `organization` target.

**The Plugin is owned by a member.** This endpoint does not apply. It handles organization-owned Plugins, and a member-owned Plugin produces a 404.